An infrastructure dashboard has Claude generate long configuration files through a custom tool, and a hand-built parser reads the stream. The developer wants the contents to show up sooner but has put it off, expecting new message types and a parser rewrite.

No new event types are involved. With `eager_input_streaming: true` on a user-defined tool, the Claude API sends the same sequence as before:

```
content_block_start -> input_json_delta × N -> content_block_stop
```

Two things differ. Timing changes, because each `input_json_delta` fragment is sent as it is generated, where the default holds a parameter until it is complete. The validation guarantee changes too, because the API no longer validates the parameter. The event handling can stay, and the work lies in a final check: a raw SSE client should `JSON.parse` the accumulated fragments strictly, then validate the result against the tool's schema.